## Egress rules and the DevTools port

Egress rules, which restrict outbound network traffic, belong on the container of any browser driven by the Anthropic TypeScript SDK's beta browser toolset (`browser_toolset_20260801`). They should allow only the hosts the task needs. They are the backstop, because request interception in the driver does not see every request. The DevTools port needs a restriction of its own: left open, it gives unauthenticated full control of the browser and bypasses the toolset's policies and its `confirm` approval callback. Let only the host running the model loop reach it.